`read:project_tags` is the scope an Enterprise Admin API key needs in order to get a tag key by its ID and read the key's text. The lookup matters when processing `claude_chat_tags_updated` activities from the Compliance API's Activity Feed. Those activities identify the changed tag keys on a Claude Enterprise chat only by IDs with the `tkey_` prefix, so the text has to be fetched separately.